`$.store` is the storage a Claude Code mod uses to keep values between sessions. A mod is a plugin whose code hooks into Claude Code events. On one machine, every local session that runs the same mod shares a single `$.store`. A value written with `$.store.set` in one session is visible to `$.store.get` in another, and that other session can overwrite it. The sharing applies to local sessions only. In an Anthropic-hosted cloud environment the store sits on the session's VM, so a key saved only on another machine or VM comes back as `undefined`.